The cold-start-interview skill of the commercial-legal plugin, published in Anthropic's anthropics/claude-for-legal repository, lists its triggers in its description. It is meant for the first use of the plugin, and for cases where `~/.claude/plugins/config/claude-for-legal/commercial-legal/CLAUDE.md` is missing or still contains template placeholders. It also applies when the user says "set up the plugin", "configure commercial contracts", "onboard me" or "let's get started".